A community theater's board meets on Thursday, and Ingrid, the part-time publicity coordinator, has to say how the past month went on social media and what she plans to change. She has no time to open each network separately.

The `metricool-insights` skill in the Metricool Social Media Management plugin for Claude reports how a user's accounts are doing in Metricool. It reads the last 30 days of every connected network and starts with the whole brand at a glance, which gives Ingrid her overview for the board. It then names the best post and the one thing to fix first, so she has a highlight to share and a single priority to propose. The review covers the networks she has connected, and it works through the Metricool connector and her Metricool sign-in.